**`stop_reason.event_ids` may overlap between idle events**

`stop_reason.event_ids` lists the tool calls still waiting on you when a Claude Managed Agents (beta) session emits `session.status_idle` with `requires_action`. In a session with async tools, where the agent can continue while a call waits, one call can be listed by several of these idle events. A repeated listing isn't a new request. Keep a record of the calls your client has already executed, and run each one a single time.